**We've moved Claude Desktop management to the Enterprise Admin Console. Is the MDM profile on our laptops now ignored? Our proxy settings live there.**

It is not ignored entirely. On a device that is managed from the Enterprise Admin Console and also has an MDM (mobile device management) profile, Claude Desktop on third-party (3P) deployments still reads a few keys from the profile. The network proxy keys are one example, and the console can't set them: `egressProxyUrl` (Proxy server URL) and `egressProxyPacUrl` (Proxy auto-config URL) carry no "Admin Console" badge.

Keep your proxy settings in the MDM profile so that the app continues to read them from there.